`/cma-server/console/features` is a path that proxies must pass for risk detection to show up in the console of a self-hosted Claude Managed Agents server. The requirement covers every proxy, and each has to pass the path with the caller's `Authorization` header. Check this proxy configuration as one of the possible causes when risk detection isn't in the console.